A designer hands over a wide 3,000-pixel SVG wordmark for a wedding-planning assistant. The developer wants venues to recognize the brand when they agree to pay for their own Claude usage.

That file doesn't meet the logo rules for an OAuth app used with Linked billing (beta). The logo has to be a PNG or JPEG, square, between 256 and 2,048 pixels a side, and no larger than 2 MB. A 1,024-pixel square PNG under the size limit would do.

In the Claude Console, the developer opens the app's **Appearance** tab, enters the homepage, and clicks **Save changes**. The logo behaves differently: it saves as soon as it's uploaded. If no logo is uploaded, customers see the app's initials in its place.